**I ran the frontier-tier Claude model during my cost search and it didn't help pick the cheapest option. Did I waste that run?**

The run has a different job. The model × effort cost walk never fires the expensive corner of the grid by construction, so the quality ceiling goes unmeasured unless you declare a quality probe. A replay of a measured ordinary-workload migration shows the split. The walk found the cost winner in two cells, with the entry tier and then the tier below both passing at low effort once the prompt was clean. The frontier-tier cell that the real program ran was not needed for that result, and it fills the role of the declared quality probe. Label your run that way.